An M&A lawyer has two targets on her desk this quarter: a software company and a life sciences company. The general contract questions apply to both, but she suspects each industry calls for extra ones.

The M&A diligence column reference in Anthropic's claude-for-legal repository, `references/ma-diligence-columns.md` in the corporate-legal plugin's tabular-review skill, lists common additions by deal type on top of its "M&A Diligence — Standard" schema.

For tech or IP-heavy targets it suggests columns for source code escrow, open source restrictions, data rights, model training rights and API access. For healthcare or life sciences targets it suggests BAA presence, regulatory filing obligations, FDA correspondence and clinical trial obligations.

She would add the first group for the software deal and the second for the life sciences deal. The standard schema is a starting point, and the purchase agreement's reps and the request list decide what matters.